With the Compliance API's Security posture endpoint, nothing from a call's result is stored. A request to `/v1/compliance/organizations/{organization_id}/security_posture` evaluates the organization's security controls, returns the entries, and keeps no copy, so the following request starts over and evaluates every control again. Code that wants to compare `id` or `rating` values against an earlier response therefore has to save that earlier response itself, along with its `evaluated_at` time.